**Can Claude Opus 5 be made to call precisely one tool from Python?**

Hi all, I'm using the Python SDK for the Claude API and would love a working example before I restructure my code.

**Answer:** Yes. Claude Opus 5 (`claude-opus-5`) supports forced tool use, so it accepts the `tool_choice` type `any`. Pair that with `disable_parallel_tool_use`:

```python
client = Anthropic()

response = client.messages.create(
    model="claude-opus-5",
    max_tokens=1024,
    tools=[
        {
            "name": "get_weather",
            "description": "Get the current weather in a given location",
            "input_schema": {
                "type": "object",
                "properties": {"location": {"type": "string"}},
                "required": ["location"],
            },
        }
    ],
    tool_choice={"type": "any", "disable_parallel_tool_use": True},
    messages=[
        {
            "role": "user",
            "content": "What is the weather in San Francisco and New York?",
        }
    ],
)
print(response.content)
```

Claude Opus 5 then calls exactly one tool. Models without forced tool use would return a 400 error for this type.